Native script means the writing system a language normally uses, such as kanji and kana for Japanese or Hangul for Korean. Among Anthropic's best practices for multilingual content on Claude Platform is submitting text in that form. The alternative, transliteration, respells the words in another alphabet, and developers who want optimal results from Claude should avoid sending it.